**128K output tokens isn't enough for the long reports I generate with Claude Opus 5. Is that a hard ceiling?**

That ceiling applies to the synchronous Messages API. If you submit the work through the Message Batches API instead, Claude Opus 5 (`claude-opus-5`) can produce up to 300k output tokens. The higher limit is a beta feature, and you enable it by sending this beta header value:

```
output-300k-2026-03-24
```

Two conditions go together here: the request runs on the Message Batches API, and it carries that beta header. For reports that don't need a synchronous reply, batching also costs less, since Batch API requests are discounted 50% on input and output.